Months of side-by-side testing for a subtitle-timing service were done against Claude Sonnet 4, and the developer wants to rerun that baseline once more. The model is now marked "retired," so she assumes it is gone everywhere.

A retired Claude model may still be available on other cloud platforms. Where depends on the model:

- Claude Sonnet 4: Claude Models on Google Cloud (Google managed)
- Claude Opus 4: Claude Models on Google Cloud (Google managed)
- Claude Opus 4.1: Claude Models on Google Cloud (Google managed) and Bedrock
- Claude Sonnet 4.5: Amazon Bedrock (`bedrock-runtime`)

For her baseline, the remaining route is Claude Models on Google Cloud (Google managed), since Bedrock is not among Claude Sonnet 4's exceptions. That platform is partner-operated, so the cloud provider sends the invoice and publishes the official pricing.